**Q: Forked skill, Claude Agent SDK, TypeScript. Can I tell from the tool output whether it went off to run in the background?**

Yes, from version 0.3.218 onward. That release changed `SkillToolOutput`, the output type for a skill call, to report `background: true` when a forked skill was dispatched as a detached background agent. Check the `background` field on the output: a value of `true` identifies a forked skill that was handed to a detached background agent. The flag arrived in 0.3.218, so code that depends on it needs that version of the TypeScript SDK or a later one.